`ant` puts the Claude API on the command line. The tool exposes every API resource as a subcommand, so a resource such as messages is reached by typing its name after `ant`, as in `ant messages create`. Beyond sending requests, the CLI formats the output it prints, can filter responses, and accepts input from files written in YAML or JSON.